A junior associate is staffed on three matters and can open only those in the firm's filing system. She wonders whether the desktop assistant can reach those files, and whether it would see more than she does.

Anthropic's Claude for legal adoption roadmap says Claude Cowork connects to iManage, NetDocuments, Box, and more document management systems through MCP (Model Context Protocol) connectors, which link Claude to outside systems. These connectors authenticate as the end user and respect entitlements, meaning access rights, at the matter and folder level. As a result, Cowork only sees what the user already has access to. When the associate works through the connector, her three matters are within Cowork's reach, and matters or folders closed to her are closed to Cowork as well.